RFC 6749 §5.1 defines the standard OAuth 2.0 token response that Claude Platform returns from `POST /v1/oauth/token` in a Workload Identity Federation exchange. It has four fields:

- `access_token` (string): the short-lived Anthropic token, prefixed `sk-ant-oat01-`.
- `token_type` (string): always `Bearer`.
- `expires_in` (integer): the seconds until the token expires.
- `scope` (string): the OAuth scope granted by the matched federation rule.

The caller passes the access token in this header:

```
Authorization: Bearer <token>
```